Shift reports at a call-center training simulator pass each shift's exact clock times to Claude's usage reporting. A supervisor notices that the numbers include activity from before the shift began and miss its final stretch.

Rounding is the cause. The beta Usage and Cost Analytics API (`GET /v1/organizations/analytics/usage` and `/cost`) rounds both `starting_at` and `ending_at` down to a UTC bucket boundary. The bucket size comes from `time_bucket_width`; when that isn't set, both ends round down to the hour.

With `time_bucket_width=1h`, a start of `2026-09-01T10:43:00Z` is treated as `2026-09-01T10:00:00Z` and an end of `2026-09-01T15:43:00Z` as `2026-09-01T15:00:00Z`. The response covers 10:00 to 15:00 UTC. To match a shift to the minute, set `time_bucket_width=1m`, which requires `ending_at` and allows at most 24 hours per request.